Since the Claude API's beta Get Current Organization endpoint (`GET /v1/organizations/me`) reports on the organization associated with the authenticated key, a request to it has to present that key. The reference example does so by sending the API key as a bearer token, that is, prefixed with `Bearer`. The header that holds it is `Authorization`:

```
Authorization: Bearer $ANTHROPIC_API_KEY
```